A seed-catalog publisher tells its agent never to use more than 20 helpers, holding five places back "for second opinions." The developer also rations those second opinions, fearing that each one uses up room a helper might need.

The reserve is unnecessary. A Claude Managed Agents session (beta) has a limit of 25 child threads, but advisor threads are exempt from it. The advisor is the model that the primary thread consults for guidance, enabled through the `advisor` setting in the `multiagent` block. Each consultation does run as a separate thread named `anthropic.advisor` and does appear in the session's thread list, yet it occupies no child-thread slot.

The developer can drop the five-place buffer and leave `{"type": "advisor", "model": ...}` threads out of any count against the limit. Cost is a separate matter, because consultations are billed at the advisor model's rates and count against a session budget.